**Q: So CodeRabbit's planner is basically a substitute for Plan Mode in Claude Code?**

No. David Loker, CodeRabbit's VP of AI, addressed this directly in Anthropic's May 27, 2026 article: "This planning system is not meant to replace Claude Code's Plan Mode." He described it as a higher-level orchestration that happens before Claude Code. Its purpose, in his words, is "to point it in a really narrow and right direction where everything that needs to be explicit is made explicit, and we are aware of all assumptions that are being made." Claude Code still does its own work afterward, picking up CodeRabbit's plan and generating a fine-grained implementation plan from it.